# Decision guide: giving a Claude Code cloud scheduled task external tools

Claude Code cloud scheduled tasks (formerly routines, in research preview) reach external services through MCP connectors, the claude.ai integrations on your account. A run can both read and write through them. A support-triage task, for instance, might read a Slack channel and create issues in Linear. Work through these questions for each tool that the task needs.

**Is the service already connected on your claude.ai account?** A task created now includes it, because all currently connected connectors are added by default. The remaining job is removal: drop the unneeded ones so that Claude has fewer tools during the run. You can add connectors in the task's creation or edit dialog. Outside that dialog, use claude.ai/customize/connectors or `/schedule update` in the CLI.

**Did you add the server locally with `claude mcp add`?** That server is stored on your machine, not on your claude.ai account, so the connectors list doesn't show it. Choose a route from this table:

| Task | Add as a connector at claude.ai/customize/connectors | Declare in a committed `.mcp.json` |
| :- | :- | :- |
| One repository, not running as threads in a project | Yes | Yes |
| More than one repository | Yes | No |
| Runs as threads in a project | Yes | No |

**Has your organization set the connector tool to `ask`?** The scheduled task can then proceed without the tool instead of holding for your approval. A task that depends on the tool, such as the triage task that must create Linear issues, needs an Owner to remove the `ask` restriction.